Suppose a person has built skills for a team's recurring processes, bundled them into a plugin, and wants colleagues to have it too. In Claude Cowork, where Claude carries out multi-step work on files, folders, and apps, the channel for passing team plugins to others is the organization's marketplace.